Claude Corps is an Anthropic program that places fellows inside mission-driven nonprofit organizations. The fellows are early in their careers and trained in AI. Each fellowship is fully funded and runs for 12 months, during which the fellow is embedded in the nonprofit and works full-time and in person on real projects.